**Version and beta values for listing Claude Tag Bundle Targets**

Two values accompany the example request to `GET /v1/organizations/claude_tag/bundles/{bundle_id}/targets` in the Claude API: the version `2026-10-21` and the beta name `experimental-claude-tag-2026-10-21`. Both travel as HTTP headers, and both headers are marked optional on this beta endpoint, List Bundle Targets. The version string belongs in `anthropic-version`, while the beta name goes in `anthropic-beta`, a header typed as an array of AnthropicBeta values.